**For registering a Google Cloud bucket as External Storage, I just pass my project ID, right?**

No, the field wants the project number. When you call the Claude API's Create External Storage endpoint (`POST /v1/organizations/external_storage`, a beta that needs `efs-2026-10-01` in the `anthropic-beta` header) for a Google Cloud Storage bucket, `provider_config` takes these four fields:

- `type`: the string `"gcp"`.
- `bucket_name`: the bucket's name, without `gs://`.
- `project_number`: the number of the Google Cloud project that holds the bucket, sent as a string. The project ID is not what goes here.
- `region`: the bucket's Google Cloud region, such as `us-east5`. It must be one of the single regions that the setup guide lists.

There is no project ID field in this configuration, so look up the project number before building the request.